# Troubleshooting: a skill will not load in the Claude Office add-in

**Symptom.** A `skills[].url` value points to a presigned storage URL. The signature is valid, the object exists and `curl` downloads it, yet the skill never loads in the Claude Office add-in.

**Cause.** The add-in makes its fetches browser-side from the Office taskpane, so every response, whether from `bootstrap_url`, an `mcp_servers[].url` or a `skills[].url`, must carry `Access-Control-Allow-Origin: https://pivot.claude.ai`. Otherwise the server answers 200, the browser withholds the response and the add-in's logs say nothing about why. Anthropic's claude-for-msft-365-install bootstrap guide names missing CORS as the most common "it's not working" cause. A presigned URL authenticates the request but does not grant CORS, and `curl` succeeds only because it ignores CORS.

**Confirmation.** Open browser devtools inside the taskpane, using right-click → Inspect on Windows or Safari's Develop menu on Mac. Find the request in the Network tab. A failed request with no response body, plus a console error naming the origin, indicates a CORS block.

**Fix.** Configure CORS once on the bucket, allowing GET from `https://pivot.claude.ai`.

On S3, put this in `cors.json`:

```json
{ "CORSRules": [{ "AllowedOrigins": ["https://pivot.claude.ai"], "AllowedMethods": ["GET"], "AllowedHeaders": ["*"] }] }
```

```bash
aws s3api put-bucket-cors --bucket <name> --cors-configuration file://cors.json
```

On GCS, the file takes a different shape:

```json
[{"origin": ["https://pivot.claude.ai"], "method": ["GET"], "responseHeader": ["*"]}]
```

```bash
gsutil cors set cors.json gs://<bucket>
```

On Azure, a single command adds the blob service rule:

```bash
az storage cors add --services b --methods GET --origins https://pivot.claude.ai --allowed-headers '*' --account-name <name>
```